**Which resource changed? Reading an MCP update notification**

A Model Context Protocol (MCP) client that receives `notifications/resources/updated` finds the changed resource in the `uri` string of the params, which must be present. That URI can differ from the one the client subscribed to, because the update might concern a sub-resource of the subscribed resource. Metadata may accompany it in `_meta`, typed `NotificationMetaObject`, but that field can be left out, as in this minimal example:

```json
{
  "uri": "file:///project/src/main.rs"
}
```

In the 2026-07-28 schema, this parameter shape is named `ResourceUpdatedNotificationParams`.